**The session viewer in the Claude Console**

The session viewer in the Claude Console was redesigned on August 19, 2026. It has three main parts: a timeline minimap, a transcript grouped by model request, and an Inspector panel. The Inspector panel covers session details and cost, raw events, per-tool statistics, mounted resources, and per-thread activity.